Prefixes such as `us.`, `eu.` and `global.` open the inference profile IDs of Claude models, and the prefix settles where the model runs. In a US region, `us.anthropic.claude-sonnet-5-5` is one such ID. An agent created through the Claude Managed Agents beta on Amazon Bedrock identifies its model this way, with the inference profile ID placed in the `model` field (`Model` for C# and Go).